Small bursts of denied AWS KMS calls show up at odd hours in the logs of a board game marketplace, and an engineer is trying to line them up with what teammates were doing. She needs a list of which actions make Anthropic test the company's key.

For customer-managed encryption keys (CMEK) on Claude Platform and Claude Enterprise, three actions start that check:

1. Verifying the key.
2. Attaching the key to a workspace.
3. Viewing the key on claude.ai.

Every check adds four expected access-denied errors to AWS CloudTrail, so a teammate who verifies a key and then attaches it has triggered two checks. To confirm that a burst belongs to one, she matches `requestParameters.encryptionContext.associatedData` (`Y21lay12YWxpZGF0aW9u`), `userIdentity.accountId` (`915198916910`), and `resources.ARN` (the key's ARN) together.